Anyone who wants to switch on Claude's memory, or to decide what Claude keeps about them, does both in one place. This matters, for instance, to a Team or Enterprise member whose memory is off until they enable it, and to any user reviewing what has been saved. Anthropic's August 25, 2026 announcement points these users to Settings > Memory.